# Timeline of a throttled call to the Zoom Contact Center API

The Zoom plugin in Anthropic's knowledge-work-plugins repository includes a JavaScript retry function, `callZoomAPI(url, options, maxRetries = 5)`. It uses exponential backoff with jitter, a growing wait plus a random extra, which the plugin's rate limiting guide calls the simplest strategy for 429 responses.

**The limits involved.** The guide sets Contact Center limits on Pro at 20/sec for Light endpoints, 10/sec for Medium, and 5/sec with 15,000/day for Heavy. Business+ accounts get 40/sec, 20/sec, and 10/sec with 30,000/day. The Heavy daily limit is shared with Resource-Intensive APIs.

**Sequence A: every attempt gets a 429 with no `Retry-After` header.** The function treats this as a per-second limit and computes:

```javascript
const baseDelay = Math.pow(2, attempt) * 1000;
const jitter = baseDelay * 0.2 * Math.random();
const delay = baseDelay + jitter;
```

1. Attempt 0 fails, and the wait is 1,000 to 1,200 ms.
2. Attempt 1 fails, and the wait is 2,000 to 2,400 ms.
3. Attempt 2 fails, and the wait is 4,000 to 4,800 ms.
4. Attempt 3 fails, and the wait is 8,000 to 9,600 ms.
5. Attempt 4 fails, and the wait is 16,000 to 19,200 ms.
6. The loop ends and throws "Max retries exceeded for Zoom API".

Any response other than a 429 is returned at once.

**Sequence B: the 429 carries `Retry-After`.** The function reads this as a daily limit and measures the time until the reset:

```javascript
const waitMs = new Date(retryAfter) - Date.now();
if (waitMs > 0 && waitMs < 86400000) {
  await sleep(waitMs);
  continue;
}
throw new Error(`Daily rate limit hit. Retry after ${retryAfter}`);
```

Here `retryAfter` holds the header's value and `sleep` pauses for the given milliseconds. A wait that is positive and shorter than 24 hours leads to a retry, and any other value produces the error.